**Who unblocks a call that needs confirmation**

A tool call that stops for confirmation in a Claude Managed Agents (beta) session with dynamic workflows stays stopped until the client replies, and if the client's loop ignores it the wait is indefinite. Calls stop this way when the tool is under `always_ask`, or under `auto` without a determination being reached. Built-in, MCP and custom tool calls can all be affected. The client recognizes one by checking the `agent.tool_use`, `agent.mcp_tool_use` or `agent.custom_tool_use` event for an `evaluated_permission` equal to `ask`.